The remember skill in the Bondery plugin for Claude saves a person, a conversation or a note in Bondery, a personal relationship manager. It needs Full access. Before saving, it searches first so that a duplicate is not added. Important dates get particular handling, because the skill replaces them as a whole list.